# Decision guide: `source`, `content`, sensitive, or write-only in the Anthropic Terraform provider

The Anthropic Terraform provider (beta) manages Managed Agents resources such as agents, skills, memory documents, vault credentials, and deployments. How a value is supplied determines whether it ends up in Terraform's state, the plain-text record of what Terraform manages.

**You are publishing a skill file.** Each `file` block of an `anthropic_skill` resource sets a `path` and exactly one of `source` (the path of a file on disk) or `content` (text written in the configuration). Choose `source` if you don't want the file's text in state, because only its hash is kept. Text supplied through `content` is stored as written.

**You are writing a system prompt, a custom tool schema, or memory content.** Expect all three to be held in state. They belong to the ordinary case for Managed Agents resources, along with skill files written as `content`.

**You want a value hidden from plan output.** Mark it as sensitive. Plans stop showing it, but the state file still contains it, so this option does not solve a concern about state.

**You are supplying a vault credential secret or a deployment's GitHub repository token.** These two are the exceptions, because their arguments are write-only. Terraform passes a write-only value to the API and keeps it out of both state and plans.

| Value | In state? |
| --- | --- |
| Agent system prompt | Yes |
| Custom tool schema | Yes |
| Memory content | Yes |
| Skill file as `content` | Yes |
| Skill file as `source` | Hash only |
| Value marked sensitive | Yes |
| Vault credential secret | No |
| Deployment's GitHub repository token | No |